Amara's weekly report lists how often Claude modified spreadsheets. A user insists that a script counted as a change only looked at cells.

The user may be right. Amara's report uses Claude for M365 traces from a custom OpenTelemetry collector, available to Claude Enterprise organizations and direct-provider deployments on Amazon Bedrock, Google Cloud Vertex AI, Microsoft Foundry, or an LLM gateway. Each `agent.tool_execution` span has `tool.read_write`, set to `read` or `write`. For six tools the value follows the permission mode and not what the tool does: `execute_office_js`, which runs a script Claude wrote, `store_blob`, and Outlook's `present_draft_email`, `present_draft_event`, `set_appointment_recurrence`, and `update_writing_style`.

They are recorded as `write` in "Ask before edits" and "Accept all edits" mode, and as `read` in "Skip all permissions" mode. A filter on `write` therefore counts read-only scripts in the first two modes and misses editing scripts in the third.